A data-export assistant is shutting down for a deploy. Its developer has written code that fires one last request per open chat, just to tell Claude that the unfinished exports were abandoned.

Those requests are unnecessary. Each export is an async tool call on the Claude Messages API: it was answered with a `running` result and has no final one yet. The API reads a call's state only from the conversation, so an application that has stopped work on a conversation can add the `failed` result to its stored `messages` and send nothing. The result takes effect the next time the conversation is sent.

The case differs when the chat is still active. If a user drops one export and keeps talking, the application ends that one call by sending its `failed` result in the next request.